Nadia, a recruiter, tries to link an applicant-tracking tool to Claude and is stopped by a message about the address she entered. She retypes it twice, suspecting a typo.

The address isn't mistyped. She is adding a custom connector, a link from Claude to a remote MCP (Model Context Protocol) server, and that URL has already been added. Two messages mean this: "You already have a connector with this URL" and "Your organization already has a connector with this URL." The next step is to find the existing entry. Nadia looks for it in her own connectors, or asks an Owner to check Organization settings > Connectors, where connectors for Team and Enterprise organizations are managed.